# Worked example: what a large tool catalog costs on Claude Sonnet 5

Suppose an agent on the Claude API does its job with two tools, but its requests also carry hundreds of other tool definitions. Anthropic measured this case on a 20-issue triage job with Claude Sonnet 5 and prompt caching on. The agent's two tools were joined by real definitions from public MCP servers, giving totals of 7, 17, 52, 102, 252, or 502 tools, with three runs per configuration.

One arm loaded every definition. The other marked the added tools `defer_loading`, which places them behind tool search so their definitions are not loaded up front.

| Total tools | All loaded | Added tools deferred |
| --- | --- | --- |
| 7 | $0.55 | $0.55 to $0.56 |
| 502 | $1.02 | $0.56 |

With everything loaded, the run cost almost doubled between the smallest and largest catalog, even though caching was active. With deferral it stayed within $0.55 to $0.56 at all six sizes. At 502 tools the saving is ($1.02 − $0.56) / $1.02, or 45%. Accuracy held in the same range: each run, in either arm, got 15 to 18 of the 20 issues right.

The scope of the result is narrow. The agent's own two tools stayed loaded throughout and received every call. Neither the tool search tool nor any catalog tool was ever invoked. The figures therefore price the burden of unused definitions, and they do not show how an agent performs when it has to find a deferred tool.